Claude Sonnet 5 has a knowledge cutoff of January 2026, meaning that it was trained on data up until that month. Sonnet 5 may not be aware of events or information that came afterward, and it may not have accurate information when asked about more recent events. For comparison, Claude Sonnet 4.6 was trained on data up until August 2025 and Claude Sonnet 5.5 up until June 2026.